**`"display": "summarized"` shows text, not cost**

The `display` setting inside the Claude API's `thinking` parameter, when set to `"summarized"`, gives thinking blocks summary text that a program can print. In the Python SDK it is written like this:

```python
thinking={"type": "adaptive", "display": "summarized"}
```

A summary lets you follow the reasoning, but it does not reveal how many tokens the thinking took. For that figure, look at the token counts in the response's `usage` object, available as `response.usage`.